The install name of a Claude Enterprise MCP tunnel is `mcp-tunnel` in the published Helm upgrade commands. An install that has a different name puts its own in each step and command, including those on linked documentation pages. Two more defaults sit alongside this one. Docker Compose commands run in the install's deployment directory. Argo CD and `kubectl apply`, Kustomize included, follow the Helm instructions wherever the tool has none of its own. All of these hold unless a step says otherwise.